**Three ways a user can answer an MCP server's prompt**

When a Model Context Protocol (MCP) server asks for information through elicitation, the feature for requesting user input during a request, the user has three options. Filling in the text fields, dropdowns, or checkboxes corresponds to the `accept` action. Explicitly refusing to provide the information corresponds to `decline`. Dismissing the prompt with no choice made corresponds to `cancel`. Protocol version `2026-07-28` therefore distinguishes a deliberate refusal from a dismissal, although in both cases the server should not carry out the action it asked about.